Building a helper that tidies level scripts for an indie game, a Java developer wants one general rule for all of its tools plus exceptions for two of them. The agent toolset in Claude Managed Agents (Java SDK, `client.beta()`) is shaped for this. Pass a `BetaManagedAgentsAgentToolset20260401Params` to `.addTool(...)` on the `AgentCreateParams` builder. Its `.defaultConfig(...)` holds the toolset's default settings, and each `.addConfig(...)` call holds the settings of one individual tool.

```java
.addTool(BetaManagedAgentsAgentToolset20260401Params.builder()
    .defaultConfig(BetaManagedAgentsAgentToolsetDefaultConfigParams.builder()
        .permissionPolicy(BetaManagedAgentsAutoPolicy.builder().build())
        .build())
    .addConfig(BetaManagedAgentsWebFetchToolConfigParams.builder().enabled(false).build())
    .addConfig(BetaManagedAgentsWebSearchToolConfigParams.builder().enabled(false).build())
    .build())
```

In this example the general rule is the `auto` permission policy (Java SDK 2.63.0+), under which a call can pause for approval. The two exceptions switch off `web_fetch` and `web_search`, with one `.addConfig(...)` apiece.